If a device keeps its AWS config and credentials files somewhere other than `~/.aws`, Claude Desktop on 3P can still use a profile there to reach Claude Platform on AWS: put the folder in the optional **AWS config directory** field, key `inferenceBedrockAwsDir`. To point at the `aws` executable, enter its absolute path in **AWS CLI path**, key `inferenceBedrockAwsCliPath`, which is optional too. The profile's name is required for this method, and it belongs in **AWS profile name**, key `inferenceBedrockProfile`.